Two output ceilings exist for requests in a Message Batch: 128,000 tokens by default and 300,000 tokens with extended output, a beta. Reaching the larger one takes a model with a batches ceiling in the output limits table, such as Claude Opus 5.5, plus the beta header `output-300k-2026-03-24`. Check the model before submitting. A request to Claude Sonnet 5.6 or Claude Opus 5.6 with `max_tokens` over 128,000 still fails, header or not, and the error may appear only after the batch has finished.